An engineer asks Claude Sonnet 5 to build a monitoring dashboard for a fleet of delivery vans, giving only a loose brief. The look resembles every other page the model has made for her and feels wrong for an operations tool. She replies "don't use that color," then "make it clean and minimal." The result is a new palette that repeats just as reliably.

On open-ended frontend and design briefs, Claude Sonnet 5 might settle into one consistent default visual style. That house style suits some briefs but can fit poorly for dashboards, dev tools, fintech, healthcare, or enterprise apps. Generic corrections tend to move Claude Sonnet 5 to another fixed palette without producing variety. Two approaches work reliably: specify a concrete alternative design, or have the model propose options before it builds anything.